**Q: We have a lot of Managed Agents deployments. If I read them in Terraform with `max_items = 0`, my understanding is that zero means "no limit" rather than "fetch nothing". Correct?**

Correct. On the `anthropic_beta_deployments` data source of the Anthropic Terraform provider, `max_items` is an optional Number that sets the maximum number of items to fetch. When it is 0, all items are fetched, and the same happens when you leave it unset. To cap the size of the returned `items` list, give it a positive number:

```hcl
data "anthropic_beta_deployments" "some" {
  max_items = 10
}
```

This block fetches at most 10 deployments.